**Q: My plugin's MCP server uses `${user_config.*}` values. I assumed every Claude app asks the user to fill them in, but Cowork never asked and the server didn't show up. Why?**

Claude Code is the surface that does what you expected: it loads an MCP server that references `${user_config.*}` values and prompts you for them.

Cowork, in the Claude desktop app, does not prompt for values. If any option that the server references has no default, Cowork ignores the server, which matches what you saw. Check that every referenced option has a default if the server is meant for Cowork.

Chat in claude.ai follows a separate rule. It ignores the server when the server's URL contains the `${user_config.*}` reference.